**From a reply to its origin, after the session is gone**

Say a session was deleted ten days ago, and an administrator now wants to know who was behind one of the model's replies in it. On a self-hosted Claude Managed Agents server with default settings, that lookup is still possible, because information about each reply stays for 45 days whether or not the session exists. The administrator finds IDs and, under single sign-on, identifiers of people, which may be email addresses. None of the conversation text is there. This information is the server's record of the model reply.